`patch_artifacts.py`, in the Claude Security plugin for Claude Code, finishes a fix run by removing the whole patch working ground. It first deletes every scratch workspace (`scratch-F<n>`). Next goes the `patch-<ts>` directory, along with `patches.json`, the prepared `findings/` and the raw diffs. Last, it removes the `.claude-security-run/` directory above that, provided nothing else remains in it. Only the `patches/` products are left behind by a fix run.